The **Claude Code Review** check run, posted by Claude's managed Code Review service on GitHub pull requests, concludes as neutral. After some pushes that keep the result of an earlier review, it concludes as skipped instead. If the repository makes this a required check, GitHub counts both neutral and skipped as passing.